**Letting Claude act in Outlook, SharePoint and Teams**

An operations coordinator at a logistics firm has Claude summarize her inbox, then copies its suggested replies into Outlook and pastes status notes into Teams by hand. She wants Claude to do those last steps, and also to add two new hires to a team.

Most of this is covered by the write tools of Claude's Microsoft 365 connector, which appear for work or school accounts when an organization enables them. They let Claude send and organize email, manage drafts and calendar events, update mailbox settings, create and update files in OneDrive and SharePoint, and send Teams messages.

Adding the new hires falls outside that set. Claude can send messages in Teams, but it can't change Teams settings, memberships or permissions, so she still handles team membership herself.